**`ZoomVideoSDKResolution` in the Zoom Video SDK for Linux**

`ZoomVideoSDKResolution` is the C++ enum that names the resolution options of the Zoom Video SDK for Linux. The SDK's API reference in the Zoom plugin, a partner-built Claude plugin in Anthropic's knowledge-work-plugins repository, gives it five values. They run from `ZoomVideoSDKResolution_90P` up to `ZoomVideoSDKResolution_1080P`, with 180P, 360P and 720P between them.

```cpp
enum ZoomVideoSDKResolution {
    ZoomVideoSDKResolution_90P,
    ZoomVideoSDKResolution_180P,
    ZoomVideoSDKResolution_360P,
    ZoomVideoSDKResolution_720P,
    ZoomVideoSDKResolution_1080P
};
```